**Q: I built my own `mcp.server.Server` with resources and prompts, not only tools. Will all of that come through if I run it in-process with the Claude Agent SDK for Python?**

It will from version 0.2.140 on. That release changed how in-process MCP (Model Context Protocol) servers are served: the SDK dropped its hand-rolled JSON-RPC dispatch and began using mcp's own in-memory transport. As a result, hand-built `mcp.server.Server` instances work at full fidelity. Resources, prompts and every result content type reach the CLI verbatim. The same version supports `mcp` 2.x alongside 1.x, with the dependency range `mcp>=1.23.0,<3.0.0`.